**A mentoring conversation about a browser demo built on the Claude API**

A junior developer was preparing a web page that calls Claude directly and lets it use a tool. A senior colleague went over the plan.

**Junior:** An old forum reply says the Claude SDK can't be used in a browser. Is that still right?

**Senior:** It predates August 22, 2024. On that date Anthropic added support for using the SDK in browsers.

**Junior:** What changed to make it work?

**Senior:** The Claude API began returning CORS headers, short for cross-origin resource sharing, in its responses. That was the server's half of the change.

**Junior:** So there is a half that I have to supply.

**Senior:** There is. The release had developers enable the feature by setting an option when instantiating the SDK:

```
dangerouslyAllowBrowser: true
```

It belongs in the SDK instantiation, where the client is created, and it is not a header. Copy the name exactly, including the word `dangerously`.

**Junior:** The same reply says tool use needs a beta header. Should I add one?

**Senior:** No. Tool use came out of beta on May 30, 2024, and from then on no beta header was required.

**Junior:** Was that only for the Claude API? Our backend team runs on Amazon Bedrock.

**Senior:** That release covered three platforms: the Claude API, Amazon Bedrock, and Vertex AI. The browser release was narrower in what it named. It concerned the SDK and the CORS headers in API responses, and it mentioned neither Bedrock nor Vertex AI.